The schemas reference (`references/schemas.md`) of the Market Researcher's competitive-analysis skill, in Anthropic's anthropics/financial-services repository, attaches one instruction to its M&A transaction table. Claude is told to state the methodology of each deal multiple, so that the figure appears together with the ratio it measures. The instruction offers two written forms:

```
State multiple methodology: "X.Xx EV/Revenue" or "X.Xx EV/EBITDA"
```